`user_actor` used to be the actor that the Claude Compliance API Activity Feed recorded on memory activities from Anthropic's bulk migration off the legacy memory experience, and it identified the user who owns the memory. On September 28, 2026, these activities switched to a `system_actor` whose `service` is `memory-migration`. Activities recorded before the switch were not relabeled and kept their `user_actor`.